**Viewing tasks and runs on Claude's Scheduled page**

The **Scheduled** page in Claude, found at claude.ai/scheduled-task, shows all the scheduled tasks you have created. It also lets you review runs in both directions: upcoming runs that are still to happen and past runs that already took place. A scheduled task is work that Claude performs on a schedule or on demand, and each one runs as its own session. The feature is available on Pro, Max, Ultra, Team, and Enterprise plans.